Claude Cowork is available on desktop on every paid plan: Pro, Max, Ultra, Team, and Enterprise. Availability on web and mobile depends on the plan. Pro, Max, Ultra, and Team plans have Cowork on web and mobile, although on Team it is in beta there. Enterprise plans get Cowork on web and mobile when an owner enables it.